Top-level effort, the effort level set for a whole Claude API request, affects prompt caching differently by model. On Claude Opus 5, Claude Sonnet 5, Claude Fable 5, Claude Mythos 5 and earlier models, changing it between requests can miss the cache for tools, the system prompt and messages. On other models the cached tools and system prompt are kept, and messages alone can miss.